The office manager of a dental practice types to Claude the way she talks: "So we've had some stuff going on with people not showing up, and I was thinking maybe something could go out to them, you know?" The reply is general advice, not the message she wanted to send.

Her prompt needs to be clear. For a prompt to Claude, being clear means three things: using simple language that anyone can understand, stating exactly what you want without beating around the bush, and leading with a straightforward statement of Claude's task.

Applied to her case, the opening becomes: "Write a short reminder message for patients who missed their appointment." The wording is plain, the item she wants is named, and the task comes first.